The solo developer of a genealogy app has the revised rules for an encryption key saved in a text file. They limit which Claude workspaces may use the key. After opening the key in AWS, the developer can't see where the JSON is supposed to go.

The policy of an existing AWS KMS key, including one used for Anthropic's customer-managed encryption key (CMEK) setup, is replaced in the AWS KMS console:

1. Go to https://console.aws.amazon.com/kms, open the key and click the **Key policy** tab.
2. Click **Switch to policy view** if that option appears.
3. Click **Edit**.
4. Replace the JSON with the new key policy.
5. Click **Save changes**.

For a workspace limit, the new policy's `AllowAnthropicCMEKCrypto` statement must list the compartment ID (the workspace's identifier) of every workspace that uses the key. A key that already protects data needs one more statement.